**Looking up the payee instead of accepting one**

Looking up a payee from a refund's ID keeps the agent from choosing who gets paid. The same reasoning covers approvals: a record filled by the approver reflects a person's decision, while one filled from agent-sent data does not. Both practices form the guidance for any custom tool that performs a risky step in Claude Managed Agents (beta) when async tools are in use and the agent calls its tools from scripts.